Before each run of her refactoring agent, Aaliyah copies the whole project folder to a backup directory. When the agent takes a wrong turn, she copies the files back by hand. She wants a way to undo the agent's edits without that ritual.

File checkpointing in the Claude Agent SDK addresses this, because it makes the agent's file edits rewindable. The option that turns it on is `enable_file_checkpointing` on `ClaudeAgentOptions` in Python, and `enableFileCheckpointing` on `Options` in TypeScript. Aaliyah enables it in the options object when she starts the session.

She had wondered whether `fork_session` (`forkSession` in TypeScript) would do the same job. That option branches a session, and `resume` continues a stored one. Rewindable file edits are what `enable_file_checkpointing` controls.